A podcast network's production agent has a fact-checker and a show-notes writer that it calls on every day. The developer lets it launch big background jobs over the back catalog, then notices that those jobs never call either helper.

This is how Claude Managed Agents (beta) works. The helpers sit in the roster, `subagents.predefined_agents`, the list of agents that the lead agent delegates to directly. The background job is a workflow run: the server carrying out a program the agent wrote that runs many agents in phases. A run doesn't use the roster. It can use agents listed in `workflows.predefined_agents` and agents it defines itself, so the two helpers must be listed there too.

Dynamic workflows work with or without a roster and an advisor. All of these belong to the `multiagent_20261001` type, which Amazon Bedrock doesn't accept.